Daniel consults for two companies and runs the same secret-rotation script for both. At the first company it succeeds. At the second, identical code with identical headers gets `404` on every attempt.

One explanation lies in how the Claude API makes organization webhook endpoints available. Anthropic turns them on for each organization separately. Until they are on for a given organization, its calls to `POST /v1/organizations/webhooks/{webhook_endpoint_id}/regenerate_signing_secret`, the endpoint that replaces a webhook endpoint's signing secret, return `404`. Access at one client therefore says nothing about access at another.

Daniel can rule out the other stated cause quickly. A request lacking the beta header `anthropic-beta: webhooks-2026-10-07` also returns `404`, but his script sends it in both cases. He should also know that organization webhook endpoints are in beta and are not available to organizations with HIPAA readiness enabled.